`version` and `path_pattern_count` are numeric fields of `ccr_agent_proxy_rule_updated`, the Claude Compliance API activity (`GET /v1/compliance/activities`) that records an update to an agent proxy rule. `version` is the rule's version after the update, and it increases by one on every update. `path_pattern_count` says how many request path patterns, either prefixes or regular expressions, narrow the requests that the rule matches after the update. A count of 0 means the rule matches every path.